The Magic Patterns plugin for Claude provides three tools, named on its Claude marketplace listing:

- `get_design`
- `read_files`
- `update_design`

Magic Patterns is, according to that listing, an AI agent specialized in frontend design, and the plugin is for discussing and iterating on its designs directly from Claude. These three names make up the tool list shown at claude.com/marketplace/plugins/magic-patterns.